`label`, a field of Claude Code's `spinnerTipsOverride` setting, is the prefix printed before your custom tips in the spinner line. It holds up to 40 characters and defaults to `Tip`, which is also the prefix of the built-in tips. The label applies to tips from user settings, the `--settings` flag and managed settings. Tips from project and local settings always keep `Tip`. The field requires v2.1.247 or later. In user settings, this shows `Acme tip: Run /review before opening a PR`:

```json
{
  "spinnerTipsOverride": {
    "label": "Acme tip",
    "tips": ["Run /review before opening a PR"]
  }
}
```